# Annotated request: a contract-drafting assistant's first call to Claude Opus 5.6

This Messages API body belongs to an assistant that previously ran on Claude Opus 4.6 and that uses compaction, a beta feature in which the model writes a summary of the conversation. The compaction setup is omitted here.

```json
{
  "model": "claude-opus-5-6",
  "max_tokens": 16000,
  "output_config": { "effort": "high" },
  "messages": [{ "role": "user", "content": "..." }]
}
```

**`output_config.effort`.** The old request had no effort field and ran at `high`. Claude Opus 5.6 defaults to `medium`, one level lower, so the field is now written out. The same edit preserves the level for code coming from Claude Opus 5, 4.8, 4.7 or 4.5, Claude Sonnet 5.5 or Claude Sonnet 5. A team may instead test several levels and pick one.

**`max_tokens`.** Claude Opus 5.6 writes long compaction summaries, and a low limit can truncate one or leave it missing. Any request that can compact needs 16,000 or more. If the effort line later changes to `xhigh` or `max`, this number has to become at least 64,000.

**What the body doesn't show.** Compared with Claude Opus 4.6, 4.5 and 4.1, the Claude Opus 5.6 tokenizer can count more tokens for identical text. Three values therefore need extra headroom: `max_tokens` (java, php: `maxTokens`; csharp, go: `MaxTokens`), the compaction trigger and the cost estimate. If the application estimates tokens on the client, compare those estimates with token counting.

**What needs no edit.** The minimum cacheable prompt, the shortest prompt that prompt caching accepts, falls to 512 tokens on Claude Opus 5.6. That is lower than on Claude Opus 4.8, 4.7, 4.6, 4.5 and 4.1, and half the 1,024 of Claude Sonnet 5. Shorter prompts can be cached with the code left as it is.